A link can be plainly visible in a client tool's output and still be treated as unseen by Claude Platform's web fetch tool. That happens when `url_sources`, the parameter that limits where fetchable URLs may come from, excludes every place the link occurred, for example through `"client_tool_results": {"type": "none"}`. The outcome is identical to requesting an address that never occurred in the conversation at all. Either way, the fetch result carries the error `url_not_in_prior_context`.